Tedious work that ships no features tends to get deprioritized, and one founder said that removing old code paths used to lose the prioritization fight every time for those two reasons. In his view, shipping the new path does not complete a rebuild; completion comes only once the old path is gone. The founder is Tanay Tandon of Commure, quoted under the "Build for rebuilding" rule in "The Claude Code guide for startups," published August 20, 2026.